**Where to put instructions for an occasional task**

Some instructions matter only for a particular task and have no reason to sit in Claude's context constantly. In Claude Code, `.claude/rules/` is the wrong home for them, because rules enter context each session or whenever matching files are opened. The better fit is a mechanism that loads content on your invocation, or when Claude judges it relevant to your prompt. That mechanism is skills.